While debugging a runner in a Claude Code self-hosted environment (Team and Enterprise, public beta), you can have it save its live tokens to a directory for inspection. That behavior is off until you set `SELF_HOSTED_RUNNER_DEBUG_TOKEN_DIR` or pass `--debug-token-dir <path>`, and it must stay out of production. A similar limit covers changing the API base URL away from `https://api.anthropic.com`: do it only when testing. No environment variable exists for that override, so the way to make it is the flag `--api-url <url>`.